**Q: Checking my understanding: in the Binder Gauntlet sample, candidates get refolded against just the IgV domain of PD-L1, not the full-length protein. Right?**

Yes. The design construct, meaning the target chain that every candidate binder is refolded against, is residues 18–132 of human PD-L1. That stretch is the IgV domain, 115 residues long. In the Binder Gauntlet sample in Anthropic's life-sciences repository, the script `fetch-sample.sh` downloads the full-length human PD-L1 sequence from UniProt entry Q9NZQ7 as `target/Q9NZQ7.fasta`. It then writes the 18–132 slice to `target/construct.fasta`, so you do not have to cut the domain out by hand.